The Claude Console Billing page, at `platform.claude.com/spending/billing`, lists the API credits included with a Claude Max, Ultra, or Team plan in its **Promotional credits** section. Both the amount and the expiry date appear there. To put those credits to use, make requests in the Console organization that is linked to the plan.